Halfway through writing a Claude Code command for her lab's data pipeline, a research engineer notices that her settings, her notes for colleagues and the actual instructions are all mixed together. She wants a clear order for them.

The self-documenting template in the command-development skill of the plugin-dev plugin (GitHub repository anthropics/claude-plugins-official) arranges a slash command file in three layers. YAML frontmatter comes first. An HTML comment block, written `<!-- ... -->`, follows and holds the documentation. The command implementation comes last: it contains the prompt content, explains what will happen, guides the user through steps and provides clear output.

A shortened version of the template shows the order:

```markdown
---
description: Clear, actionable description under 60 chars
---

<!--
COMMAND: command-name
VERSION: 1.0.0
-->

# Command Implementation

[Command prompt content here...]

[Explain what will happen...]

[Guide user through steps...]

[Provide clear output...]
```

This keeps the documentation embedded in the command, immediately accessible to users and maintainers.